**Two Google-sounding NuGet packages from Anthropic, `Anthropic.Vertex` and `Anthropic.GoogleCloud`. One of them is just the old name for the other, right?**

No, they serve two different offerings. Claude Models on Google Cloud comes in a Google-managed form and an Anthropic-managed form, and the Anthropic C# SDK has a package for each. Find out who manages the one you use, and the choice follows.

If Google manages it, install `Anthropic.Vertex`. That is the package for Claude Models on Google Cloud (Google managed).

When Anthropic manages it, install `Anthropic.GoogleCloud` and use the `AnthropicGoogleCloudClient` class from that package. It covers Claude Models on Google Cloud (Anthropic managed), and this client is in beta.